A validation line that begins with `plugins[N] plugin.json →` concerns one entry of a Claude Code plugin marketplace and not the marketplace file as a whole. The text after the prefix is a regular plugin validation message. These lines exist because the validator goes beyond the marketplace file and checks each entry that has a local path as its `source`. A marketplace owner gets both levels of checking by running `claude plugin validate .` in the marketplace directory.